**Q: `timedOut` is true on a Grep result, but the search ran only briefly. Bug? TypeScript Agent SDK.**

This can be expected behavior. Version 0.3.354 of the Claude Agent SDK for TypeScript widened `timedOut` in Grep and Glob tool output so that it is also true for an interrupted search. The flag alone therefore no longer proves that the search ran out of time.

The same release added `stoppedByMessage` to Grep and Glob output. It appears when a new message stops the search. If your app shows a "search timed out" notice, look at `stoppedByMessage` too, so that a search cut short by an incoming message is labeled correctly.